The team behind a real-estate listing assistant wrote merge logic that patches its in-memory record of pending lookups after each dropped connection. The logic is hard to trust, since nobody knows what the broken connection delivered.

For Claude Managed Agents (beta), the TypeScript reference custom tool loop (SDK 1.19.0 or later) avoids merging. Each time it connects, after opening the new stream, it wipes its tracking and replays the session's whole event history:

```typescript
seen.clear();
calls.clear();
states.clear();
done = false;
for await (const event of sessions.events.list(session.id)) track(event);
```

`seen` holds handled event IDs, `calls` holds tool call events, `states` holds each call's decision or closure, and `done` marks a finished turn. `track` applies one event to them, and `sessions` is the client's `beta.sessions`. Nothing depends on an earlier stream. A tool that was running when the process died runs again after a restart, so tools should be safe to repeat.